A developer on Claude Platform who needs to send images along with text, work in several languages, or connect the model to tools does not narrow the model choice by needing those things. Text and image input, text output, multilingual capabilities and tool use are supported by every current model. That covers Claude Haiku 5.5, Claude Sonnet 5.6, Claude Opus 5.6 and Claude Fable 5.2.